**Equipping an agent to research and save a brief**

To produce a cited brief, an agent has to search the web, fetch pages, and read and write files, ending with a deliverable at `/mnt/session/outputs/brief.md`. The writer agent in the Claude Cookbook Outcomes guide of May 3, 2026 received those abilities from one entry in its `tools` list, shown here in Python:

```python
tools=[{"type": "agent_toolset_20260401", "configs": [
    {"name": "web_search"}, {"name": "web_fetch"},
    {"name": "read"}, {"name": "write"},
]}]
```

That entry, passed to `client.beta.agents.create` in the Claude Managed Agents beta, has the type `agent_toolset_20260401`.